**Whose machine handles a web lookup, and whose handles your tool?**

Picture an agent that searches the web, opens a page, and then calls an order-lookup tool you wrote. In Claude Managed Agents (beta), the search and the page retrieval happen on Anthropic's servers through `web_search` and `web_fetch`. Those servers also run the agent loop and keep the session history until the session is deleted. The order lookup is the step that executes in your application, and a tool of that kind is a custom tool.